When a feature is unavailable, a marketplace-distributed Claude Code slash command should degrade gracefully. It should also keep its dependencies to a minimum, make its requirements clear, and run across platforms and environments. The plugin-dev plugin's command-development skill gives these three expectations the names Graceful, Self-contained and Universal, and files them under Distribution Design in the best practices summary of `marketplace-considerations.md`.